Margit writes the internal newsletter for a university's research computing office. In late July 2026 she is drafting a note on the updated standard for connecting tools to AI assistants, and she wants to know whether she can tell staff that every Claude product already works with it.

That wording would go further than Anthropic's announcement. The Claude changelog entry of July 28, 2026 made two separate statements. It said that the fifth spec release of the Model Context Protocol (MCP), with its stateless core, versioned extensions framework and hardened authorization, was live. About Claude itself, it said: "Support is rolling out across Claude products." The spec was out, while product support was described as in progress on that date. An accurate line for Margit's note is that, as of July 28, 2026, support for MCP's fifth spec release was rolling out across Claude products.